A developer at a payroll software firm writes a nightly script to tidy the list of AI assistants in the account. The plan is to shelve any assistant that hasn't been used for a while and bring it back when someone needs it. One of them handles year-end reports and sits unused for months.

On Claude Managed Agents this plan would lose the assistant for new work. Each assistant is an agent, a persisted configuration that sessions reference by ID. The call `POST /v1/agents/{id}/archive` is permanent, and no unarchive operation exists. Agents also have no `delete`, which makes archived the terminal state of an agent's lifecycle.

Had the script archived the year-end agent, its existing sessions would keep running, but no new session could reference it again. A production agent should never be archived as routine cleanup, so the developer removes that call from the nightly script.